Zero cache reads on the opening request of a cached conversation are expected, because nothing has been stored yet. One recorded run shows the pattern: asked for the title of a novel supplied in the system prompt, `claude-sonnet-4-5` logged a cache write of 187,360 tokens, a cache read of 0 and a cached share of 0.0% (Claude Cookbook multi-turn example, August 14, 2024). That opening call built the cache entry that later calls read. This create-first, read-later sequence is how prompt caching with the `cache_control` parameter works in the Claude API.